**Tracing a changed Claude Code spending cap**

An engineering manager hears from a developer that his Claude Code cap looks different from last week, and nobody remembers touching it. The Claude Compliance API activity feed, read with `GET /v1/compliance/activities`, records these changes under three types:

- `workspace_member_spend_limit_created`: a per-member or workspace-default Claude Code spend limit was created.
- `workspace_member_spend_limit_deleted`: a per-member or workspace-default Claude Code spend limit was deleted.
- `workspace_member_spend_limit_updated`: the amount of a per-member Claude Code spend limit was updated.

She requests just those:

```http
GET /v1/compliance/activities?activity_types[]=workspace_member_spend_limit_created&activity_types[]=workspace_member_spend_limit_deleted&activity_types[]=workspace_member_spend_limit_updated
anthropic-version: 2023-06-01
```

The similar-looking types without `member` in the name, such as `workspace_spend_limit_updated`, concern workspace-level API spend limits rather than Claude Code.